Where you go to retire a Claude Compliance API key depends on the product that issued it. If it came from claude.ai, it is a Compliance Access Key: the **Keys** section of the API settings page (**API** under **Organization settings**) lets you delete it and shows its permissions in a **Scopes** column. If it came from the Claude Console, it is a Console Admin API key, which offers no scopes to select and is listed and removed at `platform.claude.com/keys/admin-keys`.